**Q: Got `schema_enforcement_failed` at the end of a resumed turn. Append and move on?**

No, throw that response away. In Resumable Messages, a Claude API beta (header `resumption-2026-10-08`) that continues a paused assistant turn with a resumption token, the usual ending is a stop such as `end_turn`, after which you add the last response's `content` to the `assistant` message that holds the whole turn. `schema_enforcement_failed` is a rare case that overrides this step. Two things change when the last response reports it. Its `content` stays out of the `assistant` message, because the response is discarded. Any tool calls in it are left unexecuted as well.